`session.status_terminated` is an unconditional exit for a client loop that follows dynamic workflow runs in a Claude Managed Agents session (beta). The exit at `session.status_idle` requires an empty set of open runs and the stop reason `end_turn`. The terminated branch consults neither, so it stops the loop even while run IDs are still tracked as open. In Python, within `match event.type` inside `for event in stream:`, it reads:

```python
case "session.status_terminated":
    break
```